A list of feedback themes sorted purely by mention count does not necessarily reflect what matters for product planning. To get an order that does, a Claude Cowork user states the ranking criteria in the prompt. The example wording, "count how often each shows up and how severe it is," names both frequency and severity, so Claude ranks the themes on the two together.